A research associate has a folder of study reports and raw files from lab instruments. None of it can be searched, and copying the values into tables by hand will take days that he would rather spend at the bench.

This is the job of Data Entry Assistant, one of three Claude-powered AI assistants in Benchling's R&D platform for biotech. It takes unstructured data from study reports or instrument files and transforms it into structured, searchable records, so disconnected documents become usable data. Anthropic's case study on Benchling says that this saves hours per study and reduces transcription errors. The case study also reported that Data Entry Assistant saves scientists up to 2 weeks spent transforming complex data. That figure is an upper bound, not a typical result for every study.